**Briefing for developers embedding Anthropic Sandbox Runtime**

Anthropic Sandbox Runtime (srt) works as a library as well as a CLI. Four points concern applications that embed it.

**Two options add up to a third.** On Linux, srt stops sandboxed commands from creating user namespaces, from which they could remove the bind mounts that enforce write denies. `allowNestedUserNamespaces` turns that limit off. Setting both `allowAllUnixSockets` and `enableWeakerNestedSandbox` has the same effect. According to the srt README, an application that gathers options from several sources should extend to whoever may set that pair the same trust it extends to whoever may set `allowNestedUserNamespaces`.

**An old custom helper drops the limit silently.** The limit is normally imposed by a seccomp helper, which filters system calls. An embedder can supply its own through `seccomp.applyPath` or `seccomp.argv0`. If that helper was built before the release that introduced the namespace limit, it enforces no such limit and gives no warning. The remedy is a rebuild from `vendor/seccomp-src` in the current release.

**Most Linux targets need no compiler.** The package includes pre-generated seccomp BPF filters for x86-64 and arm. `gcc` or `clang` and the seccomp development files are required only on architectures that lack pre-generated filters. The commands are `apt-get install gcc libseccomp-dev` on Ubuntu and Debian, `dnf install gcc libseccomp-devel` on Fedora, and `pacman -S gcc libseccomp` on Arch.

**Windows setup can be driven from code.** The library exports `installWindowsSandbox()` and `uninstallWindowsSandbox()` for the alpha Windows support. Once the install is done, `SandboxManager.initialize()` and the `srt` CLI behave as they do on other platforms. On Windows, `initialize()` also verifies that the `srt-sandbox` account and the Windows Filtering Platform fence are live, and it fails with an actionable error when they are not.